Marcus runs operations at a travel agency's call floor. He is setting up a new team and wants to see which groups of monitors and monitored staff already exist before making another. In the Zoom Phone API these are monitoring groups, and two operations act on the collection path, according to the Phone endpoint inventory in the Zoom plugin of Anthropic's knowledge-work-plugins repository:

```
GET  /phone/monitoring_groups   listMonitoringGroup
POST /phone/monitoring_groups   createMonitoringGroup
```

The GET call returns a list of the monitoring groups on an account, so Marcus's developer runs `listMonitoringGroup` first to check for a suitable one. If none fits, `createMonitoringGroup` creates a monitoring group with a POST to the same path. Neither call needs a group ID. Both use the base URL `https://api.zoom.us/v2`, and exact scopes should be confirmed on the Zoom API Hub operation page.